# Code review: narrowing an enum on a live MCP event type

**Context.** The server implements the MCP Events extension (SEP-3415, created 2026-10-05, Final; protocol revision `2026-07-28` and later). It offers `incident.created` with webhook delivery, the mode in which a client registers a callback URL with `events/subscribe` and the server POSTs events to it. The change under review edits the event type's `inputSchema`, the JSON Schema for subscription arguments:

```diff
- "severity": { "type": "string", "enum": ["P1", "P2", "P3", "P4"] },
+ "severity": { "type": "string", "enum": ["P1", "P2"] },
```

**Comment 1: this goes against additive evolution.** Subscriptions can last longer than the `events/list` response they were built from. For as long as a `name` exists, its `inputSchema` and `payloadSchema` SHOULD change only additively. Enums SHOULD NOT be narrowed, and existing fields SHOULD NOT be removed, renamed or retyped. A new optional field would have been fine, since those MAY be added.

**Comment 2: here is how it fails.** A webhook subscription has a TTL, a lifetime that the client suggests and the server grants when the client subscribes. Unless the grant was no expiry, the client calls `events/subscribe` again before the TTL runs out, and that refresh sends the original arguments once more. A client subscribed with `severity` set to `"P3"` would now get `InvalidParams`. A subscription that is not refreshed expires, and the server reclaims its resources. This is why `inputSchema` SHOULD NOT be tightened in a way that invalidates `arguments` accepted earlier.

**Requested change.** Restore the four-value enum on `incident.created`. If the narrower schema is needed, it counts as a breaking change and SHOULD be published under a new event name. Serve both names during a migration period, then remove the old one.